# Troubleshooting: Claude Tag isn't usable or doesn't respond in Slack

Claude Tag lets people work with Claude by writing in a Slack channel, thread or direct message, and it answers in the same place. When that doesn't happen, check the following conditions.

**The plan or deployment doesn't include it.** Only Team and Enterprise plans on Anthropic's first-party service offer Claude Tag. Free, Pro, Max and Ultra are individual plans and don't include it, and third-party deployments don't either.

**The workspace isn't paired.** The organization must pair its Slack workspace with its Claude organization first. An install on the user's side isn't the missing step, because end users install nothing; they mention Claude in a channel that it's in.

**The channel message had no mention.** Writing `@Claude` is what guarantees that Claude picks up a channel message. Send the request again with the mention.

**One person is blocked while others aren't.** Lacking a Claude seat isn't a barrier in channels by default, since anyone in the paired workspace can tag `@Claude`. An Owner, however, can limit use to people in the Claude organization or, on Enterprise, to specific roles. Ask the Owner whether such a restriction is set.

**Channels work, but a one-to-one DM doesn't.** For a member who has connected a Claude account, the DM runs on that account and is billed to that member's seat, so the seat type matters. The member needs a seat that includes Claude Code. On the Enterprise plan, Cowork access on a **Standard** seat or a usage-based **Chat** seat is the alternative.